Dynamic workflows change what `user.interrupt`, the thread-stopping event, can do in a Claude Managed Agents (beta) session. Every workflow run carries on, since the interrupt ends none of them. Putting the ID of a run's thread in `session_thread_id` stops nothing at all. Other child threads do have their pending tool calls closed by the interrupt, but your client should not rely on the same happening for the pending tool calls of a run's thread.